**Incident review: a Claude API cost dashboard that read too low**

*Summary.* After a team added the advisor tool to its agent, the internal dashboard undercounted that agent's tokens. The advisor tool is a beta feature that lets the model running the loop consult another model on hard decisions.

*How the dashboard worked.* For each response it read five token counts from the top level of `usage` and applied a separate rate to each: uncached input, 5-minute cache writes, 1-hour cache writes, cache reads, and output. It then added up the priced counts over all requests in a task. That method is right for a plain request, and the Usage and Cost Analytics API reports the aggregate.

*Cause.* With the advisor tool or compaction enabled, some tokens show up only in `usage.iterations` and never reach the top-level totals.

*Fix.* The dashboard now sums over `usage.iterations` in place of the top-level numbers, and it charges `advisor_message` entries at the rates of the advisor model.

*Other gaps found during the review.*

- The dashboard ignored `usage.speed`. A response where that field is `"fast"` takes fast mode rates.
- Claude Haiku 5.5 traffic was priced from a single rate row. Under long context pricing, each Haiku 5.5 request takes the rates for its own prompt length, and cache reads and cache writes count toward that length.
- Nothing tracked cache-read share. Most input tokens in an agent loop should be cache reads, so a new alert fires when `cache_read_input_tokens` is small beside `input_tokens` plus `cache_creation_input_tokens`. The person on call then checks that caching is engaged and that the prompt prefix stays the same between requests.